**Keeping a slow session store from hanging a resume**

When a TypeScript Agent SDK application resumes from an external transcript backend set through `sessionStore`, an adapter that never settles does not stall the query forever. During resume materialization, every call to `sessionStore.load()` or `sessionStore.listSubkeys()` gets its own time window, 60000 milliseconds by default, and missing it makes the query fail. The window is set with `loadTimeoutMs`, an alpha option that has no effect unless `sessionStore` is also set. Below, `store` stands for the application's `SessionStore` adapter.

```typescript
const options = { sessionStore: store, loadTimeoutMs: 60000 };
```